**What happens to the worker token signing key after a restore?**

*We replaced that key after our last self-hosted Claude Managed Agents backup. How do we avoid running on the old one?*

The key that signs workers' tokens lives in the database, so the restore brings back the backup's copy. Because you replaced it since then, delete the restored key, and the server will generate a new one at startup.

On Kubernetes, connect to `<database>` as `<role>` (both from your connection string) and run:

```sql
DELETE FROM store_config WHERE key = 'worker_token_key';
```

On Docker Compose, run this from the old release's Compose directory:

```bash
echo "DELETE FROM store_config WHERE key = 'worker_token_key';" \
  | docker compose exec -T postgres sh -c 'psql -U "$POSTGRES_USER" -d "$POSTGRES_DB"'
```